The conditions for a fallback credit retry on the Claude Messages API cover content, destination, timing and opt-in. The retry repeats the request that was refused. It goes to a permitted fallback model. It is sent within 5 minutes of the refusal, carrying the token from `stop_details`. Finally, since the feature is in beta, `fallback-credit-2026-07-01` must be present on the first request as well as on the retry.